**Agent Skills: is there a standard way to catch Claude's errors before they land in real files?**

Use the "plan-validate-execute" pattern. Claude can make mistakes on complex, open-ended tasks, so an Agent Skill (packaged instructions and scripts for Claude) can put a checkpoint ahead of the real work. Claude first writes down what it intends to do as a plan in a structured format. A script then checks that plan, and execution comes afterward.

The complete workflow has five steps:

analyze → create plan file → validate plan → execute → verify

The second and third steps are the additions that surface errors early. A final verify step still follows execution.